Two envelopes reach a hospitality group's legal department on the same morning. One is a letter from a former supplier claiming money. The other is a legal order to hand over documents. The sole lawyer on duty needs a first assessment of each.

The Litigation Counsel Plugin (`litigation-legal`) in Anthropic's claude-for-legal repository has a separate triage skill for each kind of inbound item. For the supplier's letter, `demand-received` triages the demand for merit and options, and cross-checks it against the portfolio of existing matters. For the order, `subpoena-triage` classifies the subpoena, analyzes its scope, burden and privilege, and produces an objections framework and a compliance plan.

```
/litigation-legal:demand-received [path]
/litigation-legal:subpoena-triage [path]
```

Both commands take the path to the incoming item. The triage is a draft, and the lawyer reviews, verifies and decides.